# Mutable and locked settings on a message thread

A message thread (Messages API beta, header `message-threads-2026-08-12`) is set up by a create request and extended by continue requests that carry only new messages. Because the server remembers how the thread began, some settings can move later and others cannot. The SDK helper reflects that split.

Changeable fields go through an update. The call makes no API request, and its effect persists across every later turn. A value raised for one long answer stays raised until it is updated again.

| SDK | Update |
| --- | --- |
| Python, TypeScript, Ruby | `thread.update(...)` |
| C# | `thread.Update(p => p with { ... })` |
| Go | `thread.Params.MaxTokens = ...` |
| Java | `thread.update(b -> ...)` |
| PHP | `$thread->update([...])` |

Locked settings become locked once the thread has a response, and two different parties enforce this. A turn with altered `system` or `tools` is refused by the helper itself. A changed fixed field is rejected by the API, with the 400 error `thread_fingerprint_mismatch`, whose message names the fields.

The structured output format is settled early too. It is given when the helper is created, and later turns can't substitute another.

Changing `system`, `tools`, or a fixed field takes a new thread. A fork works if it is updated before its first turn, since that turn is a fresh create request. Forks carry the thinking blocks along, however. On a model with preserved thinking, a `system` or `tools` change should start from the params instead, with the thinking blocks left out.